**Finding deleted Message Batches in the compliance feed**

Calling `DELETE /v1/messages/batches/{message_batch_id}` on the Claude API removes a Message Batch together with its results. That removal leaves a record in the compliance activity feed served by `GET /v1/compliance/activities`. A reviewer who needs to see which batch deletions took place can narrow the feed with the `activity_types[]` filter, and the value to supply for this event is `platform_message_batch_deleted`.